The sector-overview skill in Anthropic's anthropics/financial-services repository devotes Step 4 to Valuation Context. It covers sector trading multiples, the valuation ratios at which the sector's companies trade, in both their current level and their historical range. It identifies what drives a premium or discount, naming growth, margins and market position. It also gathers recent merger and acquisition (M&A) transaction multiples and asks how the sector compares to the broader market.